The Groups tag of the Zoom Users API includes operations on groups themselves and on their admins, members and channels. As listed by the partner-built Zoom plugin in Anthropic's knowledge-work-plugins repository, a single member can be updated or deleted, a single admin has only DELETE, and channels have only GET for listing.

```
GET, POST           /groups
GET, PATCH, DELETE  /groups/{groupId}
GET, POST           /groups/{groupId}/admins
DELETE              /groups/{groupId}/admins/{userId}
GET, POST           /groups/{groupId}/members
PATCH, DELETE       /groups/{groupId}/members/{memberId}
GET                 /groups/{groupId}/channels
```